One role in a textile mill's AWS account seems to reach further than the others, and the developer supporting the mill's Claude order-tracking agent wants to know its limits. Its name ends in `maintenance`.

That role is part of customer-owned storage on Amazon S3, the Enterprise Frontier Safeguards (EFS, in beta) feature that keeps Sealed Safety Data in the customer's bucket. Through `maintenance`, Anthropic can:

- read and write objects under `slab/`, `media/` and `slab-manifest/`, and add delete markers to them;
- list those three prefixes and `inventory/`;
- read the inventory reports under `inventory/`;
- read the bucket's configuration;
- list unfinished multipart uploads anywhere in the bucket, not only under those prefixes.

Its firm boundary is that it never removes an object version.